A product manager named Kwame is sketching a virtual help desk built on the Zoom Video SDK. Visitors wait in a lobby session until an agent is free. He asks his engineers whether the apps can signal each other, and whether a signal sent in one session can reach people in another.

The Zoom plugin's Web example, in Anthropic's knowledge-work-plugins repository, answers both questions. The command channel lets participants exchange custom data, and the example lists four uses: application-specific signaling, session transfer or waiting room coordination, real-time collaboration data, and custom control messages. Kwame's lobby fits the second use.

The answer to his other question is no. The channel is session-scoped and does not span different sessions. A transfer message reaches a waiting visitor only if the sender is a participant in that same lobby session.